**`holds characters that you can't see or type`**

A Claude Code message that includes this phrase says the content in question contains characters that are invisible or cannot be typed. The recovery is a decision from you. Tell Claude whether to keep those characters or remove them. This response works the same way in the Claude Code CLI, the Desktop app and cloud sessions.